**Q: Long sessions outlive our repo token, so a script in the sandbox rotates it through the Claude API. Anything to worry about?**

Yes, if the sandbox is a `limited` cloud sandbox. Claude Managed Agents (beta) restricts rotating a repository's token from there, and it treats adding a file to a session the same way. With a key from the session's organization, either call returns 400. With a key from another organization, it returns 400 or 403. No key avoids the failure. The errors are not active before December 14, 2026 and reach sandboxes in stages from that date, which explains why your script may run cleanly today. Move the rotation to code outside the sandbox.